### Replacing, inserting or deleting a Jupyter cell in the Python Agent SDK

Changing a Jupyter notebook cell by cell, whether replacing, inserting or deleting, is done in the Python Agent SDK with the `NotebookEdit` tool. The operation is chosen through the optional `edit_mode`, the target cell through the optional `cell_id`, and the kind of cell, `"markdown"` or `"code"`, through the optional `cell_type`. The two keys that are not optional are the notebook's absolute path in `notebook_path` and the cell text in `new_source`.

```python
{
    "notebook_path": "/home/dev/analysis.ipynb",
    "new_source": "# Results",
    "cell_type": "markdown",
    "edit_mode": "insert",
}
```